Before asking Anthropic to review a Sign in with Claude OAuth app (beta), check how the app authenticates and where you are in the Claude Console. An app whose back end proves its identity, known as a confidential client, needs that method in place on the **Client authentication** tab; a public client sends no credential and has nothing to set up there. Your location matters as well, since review requests leave the Console from one workspace only: the organization's default workspace.